How can a tool let the model see an error screen? In the Anthropic TypeScript SDK, its `run` function returns an array holding an image block, the same way it would deliver normal output. Throwing is the wrong route for a picture, because error results with anything beyond a string or text blocks are rejected by the Claude API. That limit is why the beta `ToolError` class is passed text only. `takeScreenshot` stands for application code.

```typescript
// Inside run
const result = await takeScreenshot(input.url);
return [
  { type: "image", source: { type: "base64", data: result.screenshot, media_type: "image/png" } }
];
```